The Connect workload wizard in the Claude Console prefills two settings when it sets up Workload Identity Federation: `oauth_scope=workspace:developer` and `token_lifetime_seconds=600`. The first is the OAuth scope granted on minted tokens, and the second is the federation rule's token lifetime setting. Both can be changed for a workload that needs another scope or lifetime. The wizard's 600 seconds differs from the API default, which is 3,600 seconds when a request omits `token_lifetime_seconds`.